"Pause agents automatically" remains in force for an agent after you resume it on a self-hosted Claude Managed Agents server. Resuming doesn't exempt the agent from this risk detection rule. For as long as the agent still meets it, the next risk detection check can pause the agent again, which explains an agent that shows up as paused once more after someone resumed it.